**Does `fromEnvironment()` mean zero arguments for Microsoft Foundry?**

*The method name made me think `Foundry\Client::fromEnvironment()` in Anthropic's PHP SDK would figure everything out by itself, so I left the parentheses empty. Is that wrong?*

Yes. The API key does come from the environment, specifically from the `ANTHROPIC_FOUNDRY_API_KEY` variable, but the client must also be given either `baseUrl` or `resource`. With `baseUrl`, the call looks like this:

```php
use Anthropic\Foundry;

$client = Foundry\Client::fromEnvironment(
    baseUrl: 'https://<resource>.services.ai.azure.com/anthropic/v1',
);
```

Put your Foundry resource name where `<resource>` stands, and keep the `/anthropic/v1` path at the end of the URL. The constructor of `Foundry\Client` is private, so build the client through this static method and not with `new`.